Model coverage for compaction and preserved thinking depends on where the request is sent. This Claude Platform beta concerns thinking blocks in turns kept after the API summarizes older messages, on models that check those blocks against the conversation that produced them. The Claude API, Claude Models on Google Cloud (Google managed) and Microsoft Foundry (hosted on Anthropic) each support nine models. Claude Platform on AWS supports seven. Amazon Bedrock and Microsoft Foundry (hosted on Azure) support four apiece. Every one of these listings is for the Messages API.